Kenji's engineering group uses Claude in several ways. Some people work in a terminal, others in an editor extension, one team runs agents built on the Agent SDK, and two designers use the Code tab in Claude Desktop. He wants to know whom a single setting pushed from the Claude apps gateway will reach.

In a gateway policy in `gateway.yaml`, settings placed under the `cli` key cover terminal, IDE extension, and Agent SDK sessions. An `env` entry for `CLAUDE_STREAM_IDLE_TIMEOUT_MS`, the variable that keeps a stream open during long thinking, therefore reaches his first three groups from a policy keyed `cli`. Claude Desktop's Code tab is a separate matter that depends on the choice between the `cli` and `code` keys, so Kenji has to review that choice before counting the designers as covered.